A security engineer named Tomasz noticed that a script inside a colleague's saved skill no longer matched the version the colleague had written, and he asked why a checking step would edit the thing it checks.

The edit is a deliberate part of skill scanning in Claude Desktop on third-party (3P), the check in which a model reviews skills and plugins that users add. The model that runs a scan doesn't see some characters, whereas a program that runs the file acts on every character. To close that gap, Claude Desktop removes or replaces those characters, such as most invisible and control characters, before sending the text to the model. For a skill or plugin that gets **Pass** or **Caution**, the app then saves that same cleaned text. The file in the app is therefore the text that was sent to the model, not the original upload.